Changing one rate limit of a workspace means a POST to /v1/organizations/workspaces/{workspace_id}/rate_limits/{rate_limit_id}, which yields a `WorkspaceRateLimit`. Viewing the workspace's limits means a GET to /v1/organizations/workspaces/{workspace_id}/rate_limits, which yields `SyncPageCursor[WorkspaceRateLimit]`. The Anthropic Python SDK provides these as `update` and `list` on `client.organization.workspaces.rate_limits`. The workspace ID comes first in `list`, but `update` puts `rate_limit_id` first and accepts `workspace_id` only as a keyword.

```python
# client is the SDK client; params holds keyword parameters
limits = client.organization.workspaces.rate_limits
limits.list(workspace_id)
limits.update(rate_limit_id, workspace_id=workspace_id, **params)
```